A unit test in a surveying firm's drawing catalog asserts that a failed download echoes the identifier that was requested. Against live data it fails twice: one error shows an unfamiliar UUID, and another shows no identifier.

The catalog uses the Claude Compliance API, whose file-not-found body depends on the kind of ID. A `claude_file_...` ID gets the file's underlying UUID rather than the ID sent, from both the file and generated-file endpoints:

```text
File not found: 0d3b8f72-6c1e-4a59-b2de-7f4c9a1e5b60
```

A `claude_proj_file_...` ID gets:

```text
No file is found with the provided id.
```

Either body can mean that the file was deleted or doesn't exist in an organization the key can read; the second can also follow a save that changed the ID. The test should match status 404 and `error.type` `not_found_error`, because messages might be reworded.